A clinic administrator wonders whether a departing student could simply move a criminal defense case to a classmate without any attorney being involved. The `/semester-handoff` skill in the legal-clinic plugin of Anthropic's claude-for-legal repository says that closing a case or transitioning it to a new student "is a consequential action", so it puts a gate in front of both. The gate is the supervision workflow described under `## Supervision style` in the clinic's configuration file:

```
~/.claude/plugins/config/claude-for-legal/legal-clinic/CLAUDE.md
```

That workflow is reinforced by the Part 0 role check, which confirms that a licensed supervising attorney owns the setup. The administrator's answer is therefore that a transfer follows whatever supervision model the clinic recorded in that file, under a setup owned by a licensed attorney.